**`com.fasterxml.jackson.databind` behind Java structured outputs**

`com.fasterxml.jackson.databind`, the Jackson Databind library, does the deserialization for structured outputs in the Claude Java SDK: it turns Claude's schema-conforming JSON into an instance of the developer's class. The library has a limit that shapes how those classes are declared, since it can't instantiate non-static inner classes. A schema class therefore has to be either top-level or a `static` nested class, like this one:

```java
static class BookList {
    public List<String> books;
}
```